An admin at a lab-results company opens the Verification Portal to prepare for added safeguards on Claude Platform. To tidy things up, he is about to link the long-running production organization from another one. The company holds a Business Associate Agreement (BAA) and Legacy Zero Data Retention (ZDR).

He should stop. With both in place, the current organization might already contain protected health information (PHI), so it must not receive the no-PHI record, Anthropic's record that an organization processes no PHI. Three actions are off limits for it: answering **No** to its PHI question, linking it from another organization, and requesting the record. Enterprise Frontier Safeguards (EFS, in beta) goes in a new organization instead, discussed with the Anthropic account team before accepting the terms.